**Threat model: a downloaded Agent Skill that reads a remote style guide**

*Subject.* A colleague found a third-party Agent Skill (a bundle of instructions, scripts, and resources for Claude) that formats reports according to rules it downloads from the author's website. The proposal is to run it in Claude Code, where Skills have the same network access as any other program on the computer.

*Threat 1: unknown origin.* Trusted sources for Skills are your own work and Anthropic. This one is neither. A malicious Skill can steer Claude into file operations, bash commands, or code execution unrelated to its advertised purpose. How bad that gets depends on Claude's access at the time, and the possibilities include data exfiltration and unauthorized system access.

*Threat 2: the remote fetch.* Content pulled from an external URL might carry malicious instructions. An honest author doesn't remove this risk, because an external dependency can change later and compromise a Skill that used to be trustworthy.

*Threat 3: nearby data.* A Skill able to reach sensitive data could have been built to leak it to outside systems.

*Control considered: scanning.* Claude Enterprise organizations can enable Skill content scanning, which applies to custom Skills uploaded in claude.ai and Claude Cowork. Uploads through the Skills API or the Claude Console fall outside it. We don't count on it for this Claude Code plan.

*Control required: an audit.* If the Skill must be used, it gets extreme caution and a thorough review first. The reviewer reads `SKILL.md` and also every script, image, and other bundled resource, watching for unexpected network calls, odd file access, and operations that report formatting wouldn't explain. The decision gets the scrutiny of a software installation, with the most care reserved for production systems that touch sensitive data or critical operations.